Someone who joins a Zoom Video SDK web session already in progress may see only their own video, because people who were there earlier are not rendered automatically. The app has to render them manually: pause 500 ms after the join, then attach and append video for each other user with `bVideoOn` set.

```javascript
await new Promise(resolve => setTimeout(resolve, 500));
const users = client.getAllUser();
const currentUserId = client.getCurrentUserInfo().userId;
for (const user of users) {
  if (user.bVideoOn && user.userId !== currentUserId) {
    const element = await stream.attachVideo(user.userId, VideoQuality.Video_360P);
    document.getElementById(`video-${user.userId}`).appendChild(element);
  }
}
```

The Zoom plugin's troubleshooting guide wraps this logic in a function named `renderExistingParticipants()`.